`Anyone in your connected Slack workspaces`, the default for `Who can tag Claude` in Claude Tag (Claude in Slack, Team and Enterprise plans), also governs direct messages. Someone who hasn't connected a Claude account, other than a Slack guest, can DM Claude Tag one-to-one for a limited time on the organization's bill. After that, Claude Tag asks them to connect an account, and their one-to-one DMs then run on it. In a group DM they can ask without connecting one, and the per-person limits don't apply.